**Q: We have a BAA with Anthropic and HIPAA readiness is switched on. Can staff put patient information into Claude Desktop connected to Claude Platform on AWS?**

They can't. Anthropic's BAA (business associate agreement) doesn't extend to Claude Desktop on Claude Platform on AWS, and turning on HIPAA readiness doesn't change that. The same exclusion applies to Claude Models on Google Cloud (Anthropic managed). If your Claude Desktop on 3P deployment uses either of these two providers, PHI (protected health information) must stay out of those sessions. Tell your staff this before you roll out the connection, because the HIPAA readiness setting could otherwise lead them to believe that these sessions are covered.